Can an agent be made to wait for approval before it runs a web search or reads a page? In Claude Managed Agents it can. The web tools are `web_search` for searching and `web_fetch` for reading pages, and the feature that requires approval ahead of a search or a fetch is called permission policies.